**Q: Does Claude improvise the format of the skill that data-context-extractor produces, or is there a template? And how is it handed over?**

There are templates. The data-context-extractor skill, in the Data Analyst plugin of Anthropic's anthropics/knowledge-work-plugins repository, points Claude to three files when generating a new data analysis skill. `references/skill-template.md` is the template for SKILL.md, `references/sql-dialects.md` supplies the notes for the appropriate SQL dialect, and `references/domain-template.md` is the template for reference files. For delivery, Claude creates all the files in the skill directory, packages them as a zip file, and presents the result to the user together with a summary of what was captured.